**`disableSideloadFlags`**

`disableSideloadFlags` is a Claude Code managed setting, set by an organization's administrator. It turns off the flags that load plugins, agents and servers from arbitrary paths: `--plugin-dir`, `--plugin-url`, `--agents` and `--mcp-config`. Starting `claude` with one of them makes Claude Code exit with a message like this:

```text
--plugin-dir is disabled by your organization's managed settings (disableSideloadFlags)
Plugins, custom agents, and MCP servers can only be loaded from sources your administrator has approved.
```